Marisol, an instructional coach at a middle school, was preparing to run an AI workshop for her staff. She had three files from Claude Academy's AI Fluency for pK-12 Train the Trainer course and wasn't sure which one to send to the teachers who had signed up. Her first instinct was to forward everything.

The piece to hand out is the learner workbook. In this kit, the workbook is the asset a trainer passes along to the people being trained. The deck and the facilitator guide have a different audience: they are for the trainer. So Marisol keeps the deck and the facilitator guide for her own use in leading the session, and she gives the learner workbook to her teachers.